**`claimHostWithHostKey` and `reclaimHost` (Zoom Meeting SDK Web Client View)**

`ZoomMtg.claimHostWithHostKey` claims the host role in the Zoom Meeting SDK Web Client View using a host key, which is passed in the `hostKey` field (the example value is the string `'123456'`). Its companion, `ZoomMtg.reclaimHost`, takes the host role back and is called with an empty object. Both are host controls on the global `ZoomMtg` singleton.

```javascript
ZoomMtg.claimHostWithHostKey({ hostKey: '123456' });
ZoomMtg.reclaimHost({});
```